Disabled features are part of ZDR for Claude Code on Claude Enterprise, the zero data retention (ZDR) offering for Claude Code used through Claude Enterprise. The list of them, and the way to request enablement, is at `https://code.claude.com/docs/en/zero-data-retention`. That page applies to Claude Enterprise organizations only. It does not describe Legacy ZDR for the Claude API, the arrangement that covers Claude Code on a Commercial organization's pay-as-you-go API keys.